A platform lead at an online retailer runs an LLM gateway, a proxy between Claude Code and Google Cloud's Agent Platform. She wants all forty developers on the same model versions and isn't sure whether version settings still count once traffic passes through the proxy.

They do. Claude Code's model pins for Agent Platform apply through a gateway as well. She sets one variable per model family, replacing each placeholder with the model ID she chose:

```bash
export ANTHROPIC_DEFAULT_OPUS_MODEL=your-opus-model-id
export ANTHROPIC_DEFAULT_SONNET_MODEL=your-sonnet-model-id
export ANTHROPIC_DEFAULT_HAIKU_MODEL=your-haiku-model-id
```

The Haiku pin has a second effect: setting `ANTHROPIC_DEFAULT_HAIKU_MODEL` also moves background tasks, such as session titles, to that model. She should also watch for IDs that a developer's Claude Code version doesn't recognize, because features such as effort levels or extended thinking can stay disabled on those until their capabilities are declared.